**Before each evaluation run I confirm that my 35 reference files are still on the Claude Files API. Walking through every page of uploads feels wasteful. Any shortcut?**

Yes. Since the IDs are already known, send them to the list endpoint as `ids[]` query parameters. One request accepts up to 100 file IDs, so 35 fit comfortably. The answer always arrives as a single page with `next_page` set to `null`, which leaves no cursor to follow.

Drop your paging parameters when you do this: `ids[]` can't be combined with `page`, and it can't be combined with `limit` either. An ID that doesn't resolve to a file in your workspace is left out of `data` without an error, so compare what came back with what you sent.